Support tickets at an accounting software vendor often concern add-ons that staff wrote for themselves in Claude. The helpdesk developer cannot see some of the files in claude.ai's admin settings and has been asking colleagues to email zip copies.

The Plugins API can fetch them directly. Members keep their own plugins in personal marketplaces (containers of plugins), and a key with any one of `read:plugins`, `read:org_audit` or `read:compliance_org_data` can download those files, even ones the admin settings do not show. The last scope works only while the Compliance API is on.

```text
GET /v1/organizations/plugins/{plugin_id}/versions/{version}/content
```

These downloads can appear in the Compliance API Activity Feed, but an entry is not guaranteed, so the feed should not be treated as a complete download history. The API is for Claude Enterprise organizations only and excludes Claude Console organizations and those with HIPAA readiness enabled.